**Q: A member sent me a screenshot of "This tool is not enabled for your role." So the role grant is the culprit and I can ignore the org policy?**

The wording doesn't tell you that. In a Claude Enterprise organization, members can't tell which layer restricted a connector tool, because the message is the same whether the limit comes from the organization-wide tool policy, a custom role grant, or both. To find the cause, compare the two. Look at the per-tool policy under Organization settings > Connectors, then at the Connectors tab for each of the member's custom roles. The most permissive grant across their roles is compared with the policy, and the stricter of those two applies.